One day either way is the allowed gap between the date on an earnings call transcript and the date of the earnings release it accompanies. The rule guards against what is described as a common mistake: grabbing an old transcript and never checking its date. Claude is told to look at the date printed on the transcript before using it at all. The ±1 day requirement and the warning both belong to the earnings-analysis skill of the earnings-reviewer plugin, in Anthropic's financial-services GitHub repository.